**Q: I'm new to this. Am I right that I can speak to Claude in the Office sidebar instead of typing, and pull in outside information from there too?**

Right on both counts. The sidebar in Anthropic's Claude for Microsoft 365, where you work with Claude inside Excel, PowerPoint, Word, and Outlook, supports dictation, so you can talk to Claude instead of typing. Anthropic's suggestion is to type or talk, whichever is faster. The outside information comes through connectors, which pull context from outside sources. You access connectors directly from the sidebar.